**How to run a monthly Claude API capacity review**

This routine uses the Claude Console and the Rate Limits API to decide whether to improve caching, redistribute limits or ask for more.

1. **Record the limits in force.** Call the Rate Limits API to read the current rate limits for the organization and for its workspaces.

2. **Find the peaks.** The Usage page (platform.claude.com/spending/api-usage) carries two rate limit charts next to its token and request charts. On **Rate Limit - Output Tokens**, compare the hourly maximum output tokens per minute with the current output limit. On **Rate Limit - Input Tokens**, do the same with the hourly maximum of uncached input tokens per minute. The charts describe a given rate limit, such as one model's, so repeat the comparison for each model you use. The gap is your room to grow.

3. **Note the cache rate.** The input chart also plots the percentage of input tokens that were read from the cache. Use it to see where caching rates could improve.

4. **Adjust workspace limits.** The Rate Limits API can set workspace rate limits programmatically. Claude Platform on AWS has no per-workspace rate limit configuration, so skip this step there.

5. **Ask for more if the peaks justify it.** Choose **Request tier increase** at platform.claude.com/spending/rate-limits, which covers rate limits and the monthly spend cap. Urgent cases go to Anthropic support (support.claude.com). On Claude Platform on AWS, use **Request higher limits**; the requester needs the Admin role in the Claude Console and the IAM actions `ListAccountRateLimitIncreaseRequests` and `CreateAccountRateLimitIncreaseRequest`.